# Troubleshooting: instant compaction was slow, or session memory did not refresh

These entries apply to the Python `InstantCompactingChatSession` class in the Claude Cookbook's session memory compaction recipe. The class builds a conversation summary, the session memory, on a background thread so that `compact()` can swap it in without delay.

**`compact()` prints "Waiting for background memory update..."**
No memory existed yet, but a background thread was alive. The method gives that thread up to 30 seconds through `join(timeout=30.0)`.

**`compact()` prints "No pre-built memory, creating synchronously..."**
Memory was still missing, so `compact()` fell back to generating it on the spot. The user waits for an API call in this case. Check two things:

- Look for "[Background] Error updating memory" in the output. `_background_memory_update` catches exceptions and prints them, and a failed call writes no memory.
- Compare the thresholds. The first memory is started only after the context reaches `min_tokens_to_init` (demo default 7,500), while compaction triggers at `context_limit` (demo default 12,000).

**Memory exists but is not refreshed.**
An update needs `min_tokens_between_updates` (demo default 2,000) additional tokens since the previous one. The background method also exits early when no messages have arrived since the last summary.

**An adapted version reports too small a context.**
Confirm that tokens read from the prompt cache are counted, since they still occupy the context:

```python
cache_read = getattr(response.usage, "cache_read_input_tokens", 0) or 0
total_input = response.usage.input_tokens + cache_read
self.current_context_window_tokens = total_input + response.usage.output_tokens
```

The `getattr` default and the trailing `or 0` produce zero when the field is absent or `None`.